**Q: I'm new to administering Claude Tag. Where do I click to see the report on which skills Claude is running in Slack?**

There are two ways in. The first is Analytics, where the Skills view lives as part of Claude Tag analytics. The second is admin settings: the Usage links there also lead to the Skills view. Either route takes you to the same report, which shows how often Claude runs each skill attached in your Slack channels and which ones go unused. Anthropic announced the view as a beta on October 26, 2026, for Team and Enterprise accounts.